**A prompt that returns no matter which mode you pick**

Sam is refactoring a service with Claude Code in the terminal and keeps getting stopped by the same message: `Your organization requires approval for this tool`. He switched to `bypassPermissions` mode and wrote an allow rule for the tool, and the prompt still came back.

Neither workaround can succeed. Sam's organization set that tool, part of a claude.ai connector (an MCP server connected through claude.ai), to `ask`. Claude Code then prompts on every call Claude makes to it, including in the `acceptEdits`, `auto` and `bypassPermissions` permission modes. Matching allow rules don't skip the prompt, and the terminal offers no way to save a choice. Sam has to answer each time, and he can run `/mcp` to see which tools carry the setting.

The Claude desktop app's local and SSH sessions are the exception: `ask` doesn't reach Claude Code there, so ordinary permission rules apply.